**Q: Plain `def` or `async def` for my tool runner and approval helper? Claude Managed Agents, Python, custom tools.**

It depends on which loop you use. You write both helpers yourself: `call_tool(name, input)` runs a custom tool, and `approved_by_user(name, input)` asks a person whether a call may proceed. In the simple streaming loop over `client.beta.sessions.events.stream(session.id)`, they are ordinary synchronous functions. In the reference custom tool loop, which is built on `AsyncAnthropic`, both are `async` and the loop awaits them:

```python
approved = await approved_by_user(call.name, call.input)
text = await call_tool(call.name, call.input)
```

Declare them with `async def` for that loop. Both loops use the beta sessions API, and the reference loop needs Python 3.11 or later and `anthropic` 2.19.0 or later.